Sometimes an agent inside a Claude Managed Agents workflow run has to keep its own setup and not borrow the model and tools of the session's agent. Agents that the workflow defines can't do this, since they run on the session agent's model. The way to get it is to list the agent in `workflows.predefined_agents`. Once listed, it executes in the run under its own configuration, exactly as a roster agent does when the coordinator hands it a task. Dynamic workflows belong to the Managed Agents beta.